A hotel group gives each of its brands a concierge bot in its own workspace on Claude Platform on AWS. The plan is for the boutique brand's manager to review only the flagged conversations from the boutique bot, so a developer puts that workspace's ARN in the IAM policy.

IAM cannot draw that boundary. The Safety Cases API, which covers messages flagged by automated safety monitoring, uses account-scoped actions: `RevealAccountComplianceReviewCases`, `RevealAccountComplianceReviewNotices`, `RevealAccountComplianceReviewItem`, and `RespondToAccountComplianceReviewCase`. They take `Resource: "*"` and cannot be narrowed to the cases of a single workspace or a single region.

Granting them to the boutique manager would reach Safety Cases from every brand. The group should instead pick reviewers it trusts with all of the organization's Safety Cases and flagged messages, and give the actions to them alone.